Encrypted copies of prompts and responses going to an organization's buckets mark the point at which requests gain program access on Claude Models on Google Cloud (Google managed). This applies to requests covered by Enterprise Frontier Safeguards (EFS, in beta), in a project that has been opted in to EFS. One more condition has to hold: the project needs the Cyber Verification Program turned on.